`max_retries` is the Anthropic Python SDK setting for how many times a `429` error from Claude fast mode (`speed: "fast"`) is retried automatically; the default is up to two retries. Other SDK languages spell the option differently. TypeScript and PHP use `maxRetries`, Java uses `.maxRetries()`, C# uses `MaxRetries`, Go uses `option.WithMaxRetries()`, and Rust uses `.max_retries()`. In Python, `with_options` can apply it to a call:

```python
client = anthropic.Anthropic()

response = client.with_options(max_retries=0).messages.create(
    model="claude-opus-5-5",
    max_tokens=1024,
    speed="fast",
    messages=[{"role": "user", "content": "Hello"}],
)
```